**Could someone sketch the skeleton of a manual agentic loop for the Claude Messages API? Python is fine.**

Repeat while `stop_reason` is `tool_use` or `pause_turn`, and execute tools only at `tool_use`:

```python
while True:
    response = client.messages.create(
        model="claude-opus-5-6", max_tokens=16000, messages=messages, tools=tools
    )
    if response.stop_reason not in ("tool_use", "pause_turn"):
        break
    messages.append({"role": "assistant", "content": response.content})
    if response.stop_reason == "tool_use":
        messages.append({"role": "user", "content": run_tools(response.content)})
```

Here `run_tools` is your own function, and every `tool_result` it builds must carry the matching `tool_use_id`. Appending the whole `response.content` preserves the `tool_use` blocks. A `pause_turn` comes from server-side tools reaching their iteration limit; resend without adding a user message, and add a cap on resumes, which this sketch omits. If you set `pause_after_compaction`, continue on `compaction` too. Async tools need a different exit condition.